**Question.** A contributor pasted a database password into a reference markdown file inside our Agent Skill. They argue it's harmless because it isn't in a script. Are they right?

**Answer.** They aren't. The rule covers all Skill content, markdown included. API keys, tokens, or passwords hardcoded in an Agent Skill's files or scripts are rated High concern in the enterprise risk tier assessment, because the secret gets exposed in two places: Git history and the context window.

Remove the password from the Skill and supply it through an environment variable or a secure credential store. Credentials should never appear in Skill content. Verifying that none are hardcoded is step five of the review checklist, which applies to Skills from internal contributors and third parties alike.